**Design note: the elapsed-time clock in a multi-agent team**

**Context.** Our design uses a Claude Opus 5.5 lead agent on the Claude API that can start helper agents of the same model through a tool. We want to apply the elapsed-time technique, a sentence saying that time matters plus a clock of elapsed seconds.

**Wiring.** The sentence closes the task in the first `user` message, after a blank line, and it also closes every brief handed to a helper.

**What the measurements cover.** Anthropic tested such a team at `medium` effort with no cap on the number of helpers, and the lead seldom delegated. Without the time changes, it started a helper in:

- 5 of 300 attempts on DRACO, a deep research benchmark
- 13 of 1,479 attempts on Humanity's Last Exam (HLE)
- none of 280 attempts on a physics problem set

The team numbers therefore mostly describe a lead working alone with the team's instructions and tools. They say little about heavy delegation.

**Results.** On the typical DRACO task, the unchanged team needed about half the time of a single agent and scored 3.3 points lower. With the sentence and clock added, the team took 17% less time at 20% lower cost, and its score fell 1.6 points. On HLE the team's time for the typical question moved by 3% or less with no clear score change, whereas a single agent's average time there fell 43% and its average cost 37%, driven by a few very long questions.

**Decision.** Adopt the technique, and measure it on our own tasks if our lead delegates often.